# Code review: a TypeScript wrapper for Managed Agents

A pull request adds a thin TypeScript layer over the Claude Managed Agents beta. It binds these method references:

```typescript
const attachResource = client.beta.sessions.resources.create;
const listRuns = client.beta.deployment_runs.list;
const removeDeployment = client.beta.deployments.delete;
```

It also attaches `anthropic-beta: managed-agents-2026-04-01` to the project's Files API and Skills API requests.

**Comment 1: session resources use `add`.** The method that attaches a resource to a session is `sessions.resources.add`, not `create`. Its siblings are `retrieve`, `update`, `list` and `delete`, and archiving is not offered. The Go SDK mirrors this with `Sessions.Resources.Add`.

**Comment 2: the runs resource is spelled differently in TypeScript.** Python reads deployment runs through `deployment_runs.list` and `deployment_runs.retrieve`. TypeScript keeps the method names but calls the resource `deploymentRuns`.

**Comment 3: the SDK method set for deployments has no `delete`.** It consists of `create`, `update`, `pause`, `unpause`, `archive` and `run`. Use `archive` here, or `pause` if the deployment should later resume with `unpause`.

**Comment 4: drop the beta header on Files and Skills.** Both APIs are out of beta, and their requests need no `anthropic-beta` value.

The corrected names are:

```
client.beta.sessions.resources.add
client.beta.deploymentRuns.list
client.beta.deployments.archive
```

**A broader suggestion.** If the wrapper grows to define agents and environments, consider leaving that part out. For most users the recommended route is version-controlled definition files synced by the `ant apply` CLI command, which drives the same REST API that the SDK does.